**I run a Telegram channel for a small service and we're launching something next week. I installed Telegram Posts Skills - Automations.app. Is there a skill in it for writing the launch post, or for tightening the draft I already have?**

Yes, telegram-channel-announcement handles both. According to the plugin's Claude marketplace listing, this skill drafts a new Telegram channel announcement or improves an existing one, and a service launch is one of the cases it names. The others are product updates, event reminders and breaking operational notices. It works from dated, verified facts, so your launch post is meant to rest on details that carry a date and have been checked.